Preparing a board briefing, a chief of staff needs one sentence on what role companies actually give AI. Is it mostly a sounding board for ideas, or does it get the work done?

The 2026 State of AI Agents Report answers that enterprises are delegating, not collaborating. Drawing on Anthropic's 2025 Economic Index, where 77% of business API usage involved handing off complete tasks, it describes enterprises embedding AI into workflows as a workhorse and not necessarily as a thought partner. The report says its own survey lines up with this view: 97% of respondents expected increased efficiency gains from their agentic deployments over the next 12 months. For the briefing, the 97% figure is an expectation that respondents reported, not a measured result.